The edit on a launch video is done, and a marketing coordinator has three chores left before the deadline: choose the preview image, give a teammate access, and get the finished file out. He has been working in Claude and would prefer not to switch windows.

The Tella connector for Claude covers these last steps for videos in a Tella library. Under the heading "Share and ship," Tella's listing in the Claude marketplace says a user can set thumbnails, add collaborators and export finished videos without leaving Claude. The coordinator asks Claude in plain language to set the thumbnail, add his teammate as a collaborator on the video, and export it. Among the connector's tools is `add_collaborator_to_video`.